**Q: Claude lets me take on work well outside my field, which is great, but honestly I can't tell whether the results are any good. What do people do about that?**

You have company. In Anthropic's 2026 interviews with Claude Academy participants, lack of subject expertise was the most commonly named barrier to discernment (judging whether AI output is accurate and relevant), ahead of time pressure. The report, "How people check Claude's work," recommends building a panel of experts. Work out whom you would call for a second read in each domain outside your expertise, and contact them before you ship the work. Then reciprocate: when a colleague brings you something in your own area, five minutes of your review makes their check possible. The participants were self-selected and skewed experienced and technical.